A prompt that was modest on the first request of a turn may be much larger by the third, because output generated so far has become part of what the model sees. On some models, that growth can move the resuming request onto long context pricing. Developers budgeting for Resumable Messages, which is in beta, should account for accumulated output and not just the original prompt size.